**Q: Can I stop Claude Code from running under a claude.ai account that belongs to some other organization? I'm the IT admin for our HIPAA-ready Claude Enterprise setup.**

Yes. The managed setting `forceLoginOrgUUID` does this. Set it to your organization ID, which an Owner can copy from claude.ai admin settings at claude.ai/admin-settings/organization:

```json
{
  "forceLoginOrgUUID": "xxxxxxxx-xxxx-xxxx-xxxx-xxxxxxxxxxxx"
}
```

With the key in place, Claude Code exits at startup whenever the claude.ai sign-in belongs to another organization.

Check the value carefully before you deploy it. If it doesn't match your organization ID, Claude Code exits at startup for every developer who signs in with a claude.ai account, including your own members. Setting this key also makes Claude Code refuse sessions that authenticate with `ANTHROPIC_API_KEY`, `ANTHROPIC_AUTH_TOKEN`, or `apiKeyHelper`.